**Two requests that should fail with a customer's token**

Proof that a Linked billing access token is confined to its customer comes from two deliberate failures. For the first, refresh the customer's tokens, wait a few minutes, and call Claude with the old access token. For the second, use the customer's token on a request that names a different one of your user profiles. In Claude Platform OAuth, currently a Beta Service, the old token should be refused with `401 authentication_error`, and the request naming the other profile should be refused with `400 invalid_request_error`.